Adding a savings account at a bank that Claude already reads means linking that bank a second time in Personal Finance, the US beta on Pro, Max, and Ultra plans. Share every account that Claude should read, including the earlier ones, because only the accounts shared in the new sign-in are read once it replaces the old one. When Claude reports that the bank is already linked, the right choice is "Switch to the new link," which also serves to fix a bank. To leave things unchanged, pick "Keep it as it is."